# Decision guide: did a person or a process cause this compliance activity?

When you read the Compliance API feed at `GET /v1/compliance/activities`, the activity type sometimes tells you who acted and sometimes leaves several candidates. Use these cases to decide how much the type alone proves.

**A skill turned on or off for a member.** The type settles it. `claude_skill_enabled` or `claude_skill_disabled` means the user did it for their own account. `claude_skill_auto_enabled` means the member did not, and `trigger` gives the cause, such as another member sharing an eligible skill with them. If an automatically enabled skill is later switched off automatically, you get `claude_skill_auto_disabled` with a `reason`.

**A Claude Security finding changed.** Deletion is clear, since `claude_security_finding_deleted` is a permanent deletion by a user. A resolve or reopen, logged as `claude_security_finding_updated`, needs a look at the actor. It may be a user, or a system actor whose `service` field names the automated Claude Security process.

**A published artifact disappeared.** `claude_published_artifact_deleted` has four possible origins: the creator, an organization admin, a call through the Compliance API, or Anthropic, for example when removing it for a policy violation. Several entries for one artifact do not imply several actors, because a retried deletion can add another.

**A published artifact came back.** `claude_published_artifact_restored` is Anthropic's action. It makes available again an artifact that Anthropic had unpublished and reverses any deletion activity on record for it.

**The Compliance API itself was used.** `compliance_api_accessed` is generated automatically for every request, including those from your own scripts. `compliance_review_case_responded` points to a customer's response, sent through the Compliance API, that closed a review case.